# Reference: what each client puts on the wire when `ANTHROPIC_API_KEY` is also set

Linked billing, a feature of the Claude Platform OAuth beta, gives each linked customer an OAuth access token that can bill that customer alone. The limit belongs to the token, so it holds only when the token is the credential that the Claude API uses. The table below applies to a process where `ANTHROPIC_API_KEY` might be set beside the customer's token.

| Client | Credential sent | Result |
|---|---|---|
| Anthropic SDK client given the token when it is built | The token only | Limited to that customer |
| Anthropic SDK client that reads the token from `ANTHROPIC_AUTH_TOKEN` | The API key, in place of the token | Not limited to that customer |
| `ant` CLI | The API key, in place of the token | Not limited to that customer |
| Other clients | Possibly both | When both are sent, the key wins, except on the Models endpoints, where the request can be refused |

## Reading the table

The first two rows can describe the same SDK. What separates them is how the token arrives: handed to the client as its authentication token at construction, or picked up from the environment. Only the first route keeps the key off the request.

The `ant` CLI takes a customer's token from `ANTHROPIC_AUTH_TOKEN`, so the environment of each command needs `ANTHROPIC_API_KEY` unset.

The last row shows that a token present on the request is not enough. When a key travels beside it, the Claude API authenticates with the key, and the request loses its confinement to one customer. A call to a Models endpoint may be refused in that situation, so its behavior does not predict what other endpoints do.